**Surely resuming long turns is only for the newest Opus?**

*A colleague told me Resumable Messages needs the latest Opus model, which would rule out our Haiku and Sonnet jobs.*

Your colleague has it too narrow. Resumable Messages, the beta Claude API feature that continues a paused response with a resumption token, supports fourteen models:

- **Haiku:** `claude-haiku-5-5`
- **Sonnet:** `claude-sonnet-5-6`, `claude-sonnet-5-5`, `claude-sonnet-5`
- **Opus:** `claude-opus-5-6`, `claude-opus-5-5`, `claude-opus-5`, `claude-opus-4-8`
- **Fable:** `claude-fable-5-2`, `claude-fable-5-1`, `claude-fable-5`
- **Mythos:** `claude-mythos-5-2`, `claude-mythos-5-1`, `claude-mythos-5`

Compare the exact model IDs in your jobs with that list. If they run `claude-haiku-5-5` or one of the three Sonnet IDs, they qualify.